Where should the credential for a meeting come from, and when is it used? A backend engineer supporting an Unreal training simulator has been asked this by the client team. The Unreal join/start pattern in the Meeting SDK skill of the Zoom plugin for Claude, a partner-built plugin in anthropics/knowledge-work-plugins, answers both parts. Its wording is "Authenticate with backend-provided short-lived token/signature." The credential therefore comes from the backend, and it is meant to be short-lived.

Timing is fixed by the sequence. Authentication is step two of four: the Unreal client first initializes the wrapper SDK context, then authenticates with what the backend supplied, and only afterwards triggers join/start through the wrapper API. The engineer's job is to have the backend supply that token or signature so the client can authenticate between those two steps.